**The two waits that user input should interrupt**

An async tool loop for the Claude Messages API waits in two places while a slow call is running. One is a hold: Claude calls the wait tool (type `wait_20261101`, name `wait`) and the application leaves that call unanswered. The other begins after Claude ends its turn with a call still running. A loop that accepts new user messages should stop waiting in both places when the user sends one. The sample Python loop lacks this logic, as it sends just one user message at the start.